**Managing MCP tunnels programmatically**

A developer who wants to script tunnel administration on Claude Platform has several operations available over HTTP: set up a new MCP tunnel, see which ones exist, archive one, register a CA (certificate authority) certificate, and reveal or rotate the tunnel's token. All of them belong to the Tunnels REST API, whose base path is `/v1/tunnels`. MCP tunnels are a research preview, so access has to be requested first.